Marisol, a backend developer at a research consultancy, wants Claude to answer questions from thousands of paper excerpts. Right now she pastes excerpts into each prompt by hand, and she needs a place to store them and search them by meaning.

A vector database does this job: it stores embeddings (numeric vectors that represent text) and lets her query them. The Claude Cookbook tutorial "Claude RAG agents with LangChain v1", published March 14, 2024, builds a retrieval-augmented generation (RAG) agent with Claude as the LLM, Voyage AI for embeddings and Pinecone for retrieval. Its Python code pins `pinecone-client==3.1.0`, and Pinecone requires a free API key. Marisol connects like this:

```python
from pinecone import Pinecone

PINECONE_API_KEY = "<YOUR_PINECONE_API_KEY>"

# configure client
pc = Pinecone(api_key=PINECONE_API_KEY)
```

The `pc` client then lists, creates, describes and opens indexes for the agent's knowledge base.